Enterprise Frontier Safeguards (EFS, in beta) supports two bucket providers for customer-owned storage, and where you use Claude decides which ones are open to you:

- **Claude Platform** (the Claude API, set up in the Claude Console): Amazon S3 or Google Cloud Storage.
- **Claude Platform on AWS:** Amazon S3.
- **Claude Models on Google Cloud (Anthropic managed):** Google Cloud Storage.

Of these three platforms, only Claude Platform offers a choice of provider.